**Q: Surely it's safer for an AI-built timeline to mark anything that might matter as key. Isn't that how the litigation-legal chronology skill handles it?**

The skill takes the opposite approach. The chronology skill in Anthropic's claude-for-legal litigation-legal plugin tags events 🔴 Key, 🟡 Relevant or ⚪ Background, and it explicitly warns against overusing the top tier. In its words, "a chronology of 300 entries with 300 🔴 tags has no tags." Claude is told to reserve 🔴 for events that would genuinely move a factfinder. When there is doubt about whether an event reaches that level, the instruction is to use 🟡.